**Q: Building a table that maps Claude API status codes to "retry" or "give up." Which ones belong in the retry column?**

Three codes belong there: 429 (`rate_limit_error`), 500 (`api_error`) and 529 (`overloaded_error`). Each describes a condition that retrying handles: too many requests, an Anthropic service issue, or temporary overload of the API.

Your table needs one footnote on the 429 row. When a 429 comes from reaching the usage tier's monthly spend cap, retries fail until access resumes, so treat that case as "give up for now." It arrives without a `retry-after` header, and on the Messages API `error.details.error_code` is `enforced_spend_limit_reached`.

Codes 400, 401, 402, 403, 404 and 413 are not retryable.